**Checking, saving or removing a Telegram bot token in Claude Code**

Three tasks around the Telegram plugin's bot token share a single command. To remove the token, the user passes `clear`; the `TELEGRAM_BOT_TOKEN=` line is then taken out of `.env`, and the whole file goes when nothing else is in it. To store a token, the user passes the token itself. To see current status with guidance on what to do next, the user passes nothing. The command behind all three is the `/telegram:configure` skill in Anthropic's claude-plugins-official GitHub repository.